**Our vector store for a Claude retrieval app is getting expensive. It's full of Voyage AI float vectors. Is there a way to get smaller numbers back instead of compressing them ourselves?**

What you want is quantization, which converts high-precision values such as 32-bit single-precision floats into lower-precision formats. Moving to 8-bit integers reduces storage, memory, and costs by 4x, and moving to 1-bit binary values reduces them by 32x.

Supported Voyage AI models do this through the `output_dtype` parameter, which sets the output data type. It accepts five values: `float` (the default), `int8`, `uint8`, `binary`, and `ubinary`. The `int8` and `uint8` types are the 8-bit options, while `binary` and `ubinary` are the single-bit ones. Confirm that your model supports the type you want in the "Create text embeddings" reference of the Atlas Embedding and Reranking API.